A Claude Tag message count of null and a count of 0 can have different causes in a Claude Enterprise organization's per-user analytics. Null has two possible explanations: the Claude API could not read Claude Tag data for that request, or the row is not project-filtered and no covered day was measured. On a row filtered by project, with readable data, the value is 0. These rules govern `claude_tag_metrics.active_message_count`, which counts activity-making Slack messages and is returned by List User Activity at `GET /v1/organizations/analytics/users` to keys with the `read:analytics` scope.